Claude Desktop on 3P (third-party) drops a Foundry gateway URL that arrives from a bootstrap server if its origin differs from the origin of `bootstrapUrl`. There are two ways the check stops mattering: `bootstrapOidc` is set, or the URL comes from an MDM profile, the local configuration file or the Enterprise Admin Console rather than from the bootstrap server. This restriction is called origin pinning, and it covers the "Azure AI Foundry base URL" key, `inferenceFoundryBaseUrl`.